**The `limit` parameter of List projects**

`limit` is an optional numeric query parameter on the Compliance API endpoint `GET /v1/compliance/apps/projects` (List projects). It sets the maximum number of projects in the response. The default is 20, the minimum is 1 and the maximum is 100. This request asks for up to 100 projects:

```bash
curl "https://api.anthropic.com/v1/compliance/apps/projects?limit=100" \
    -H 'anthropic-version: 2026-10-21' \
    -H "Authorization: Bearer $ANTHROPIC_COMPLIANCE_API_KEY"
```